Windows Subsystem for Linux (WSL) is not a requirement for Claude Desktop on third-party (3P), and there is no installation path for the app inside WSL. Users on Windows run the Windows app. The sandbox that it uses for tasks relies on the virtualization built into the operating system, and the readiness check verifies that virtualization.